Thread limits on a dynamic workflow run in Claude Managed Agents (beta) come in two kinds, both set by the server and not configurable. A run, which is a many-piece job the agent starts, can have 64 threads working at once today; at that point it creates no more until one finishes, and the API doesn't promise this number. The second limit is 1,000 threads over the run's life. Going over the server's lifetime limit ends the run with `result.error.type: "thread_limit_error"`, yet a run's thread count might still pass 1,000, so it is not a hard ceiling.